**Worked example: building a voice guide with /org-voice-guide**

Kofi Mensah is the development director at Maple Hollow After-School Project, a fictional nonprofit with a reading program. He wants every draft from the Claude for Nonprofits fundraising skills in Claude Cowork to sound like Maple Hollow, whoever asks for it. The `/org-voice-guide` skill is built for this. It writes down an organization's voice: its style and tone, what it calls the people it serves, and how it asks for support.

**What he supplies.** The skill needs the organization's voice or style guide, if one exists, and three to five examples of its materials. Newsletters, website pages, grant applications and donor letters all qualify. They can be attached to the message, or Claude can find them in connected tools. Kofi uses three past letters. The examples should cover each audience the organization writes to, such as donors, funders and the people it serves, because that is how Claude learns the voice for each one.

**What he asks.** "Can you learn how we write, so your drafts sound like us? Use these three letters. Show me the guide and a sample so I can check it sounds right."

**What Claude does.** Claude first looks for an existing voice guide. When there is none, it builds one from the materials, asks questions to fill the gaps, and marks the guidelines that are its own suggestions. It then writes a short sample in Maple Hollow's voice.

**How he approves it.** Kofi reads the sample out loud and names any part that sounds wrong before approving. Claude saves the guide once he confirms the sample, then offers to share it with his team and add it to the map of record locations, so the other skills can use it.